**Q: What reasons for stopping a study early does the clinical-trial-protocol skill include?**

Anthropic's clinical-trial-protocol skill, in the anthropics/healthcare repository, names six circumstances for early termination in protocol Section 10.2:

1. **Unacceptable safety profile:** the rate or severity of serious adverse events (SAEs) exceeds acceptable risk.
2. **Futility:** an interim analysis demonstrates a low probability of achieving the study objectives.
3. **External data:** new data from other studies render the study obsolete or unethical.
4. **Regulatory authority decision:** FDA or another regulatory body requests termination.
5. **Sponsor decision:** the sponsor stops for business, financial or strategic reasons.
6. **Inadequate enrollment:** the study cannot enroll enough participants within a reasonable timeframe.